"The founder's playbook: Building an AI-native startup" is a practical guide that Anthropic published on May 14, 2026. It shows how founders use AI at every stage of the startup journey, and it supplies exercises, frameworks, and prompts for working with Claude. The article that introduces the playbook lists Claude Cowork, Claude Platform, Claude Code, and the Claude apps as its related products.